**Comparison: two ways of running Claude on data in Snowflake**

Power Digital and ThoughtSpot both run models like Claude on data held in Snowflake, according to Anthropic's article of September 23, 2026. They use different Snowflake features and serve different users.

| | Power Digital | ThoughtSpot |
|---|---|---|
| Product | Nova, built by the marketing agency for its teams and clients | An agentic analytics platform for business users |
| What the product does | Powers reporting, in-house tools and models that improve marketing performance | Delivers decision-ready insights and trusted answers through deterministic and verifiable queries |
| Snowflake feature used to run models | Snowflake Cortex AI | Snowflake's inference API |
| Data the models run on | Client data, connected through Nova, which runs on Snowflake | Customers' data inside Snowflake |

At Power Digital, Snowflake makes it quick to set up a secure data environment for each client, and models run directly on that data within the existing governance framework. At ThoughtSpot, insights are grounded in the semantic and context layer of the user's company, and the inference API keeps data, business context, access controls and AI inside one ecosystem. Francois Lopitaux, ThoughtSpot's SVP Product Management, said its Agentic Analytics platform runs on Claude.

Snowflake's Omar Bed-Mohamed, Director, Enterprise Technology Partnerships, made a related point: "Claude runs directly in Snowflake, so our customers’ governance, context and permissions are already in place as the foundation for trusted insights on day one." He also said that Claude Marketplace lets customers send part of their Anthropic commitment straight to Snowflake for AI workloads.